Claude, Claude Cowork and Claude Code each had a place at T. Rowe Price when the firm and Anthropic announced their expanded work on September 10, 2026. Portfolio managers and analysts at the global investment management firm were working with Claude and Claude Cowork on fundamental research. Its developers were using the third product, Claude Code, to build investment tools.